The troubleshooting checklist of the partner-built Zoom plugin (anthropics/knowledge-work-plugins) opens with three clues that a failed Zoom REST API call provides. According to the checklist, the HTTP status code indicates the error category: auth, validation or server. The error message provides specific details. The Zoom error code maps to a specific issue. Zoom's error response carries the last two in its `message` and `code` fields:

```json
{
  "code": 300,
  "message": "Request Body should be a valid JSON object."
}
```